Ten is the number of issues an analysis agent is told to prioritize, after grouping them, when it finds too many. If the code is unclear, the instruction is to request clarification rather than guess, and if nothing is wrong, the agent gives positive feedback and validation. These three rules are the edge case handling of Pattern 1, the analysis agent template in `system-prompt-design.md`, a reference in the agent-development skill of Anthropic's plugin-dev toolkit for Claude Code.